**Am I right that the role I pick during regulatory-legal setup changes what the documents look like afterward?**

That's correct. The role chosen in the cold-start interview of the regulatory-legal plugin, in Anthropic's `anthropics/claude-for-legal` repository, feeds the work-product header and the output framing of every skill in the plugin. Someone who answers as a lawyer gets an "ATTORNEY WORK PRODUCT" header. A non-lawyer gets research framing instead, along with attorney-review checkpoints before any step that faces a regulator. The question is asked in Part 0 of the interview, under "Who's using this?", and both the quick start and the full setup include that part.